The Conquest MCP Server, a Claude marketplace plugin that connects Conquest to Claude, includes a group of tools for retrieving information about a client's plan. The group contains `get_plan_data`, `get_plan_goals`, `get_plan_insights`, `get_plan_kpis`, `get_plan_portfolios`, `get_plan_projected_values` and `get_plan_strategies`. Each of these names begins with `get_plan_`, followed by the kind of plan information involved.